The Admin API moves cost-control workflows into scripts for Claude Enterprise organizations that manage limits across many groups, so that controls scale with the organization. Anthropic's July 2, 2026 announcement listed three uses: automating increase-request reviews, identifying members close to their spend limit, and flagging rapidly changing usage, all at scale.